Substantive answers about a country's employment law come from outside counsel, by way of a briefing request, whenever a team plans international hiring with Anthropic's claude-for-legal employment-legal plugin. No country skips that route. The tool doing the planning declines both to give advice on specific local employment law and to recite country-specific rules from what it knows. These limits are stated by the international-expansion skill in its list of things it does not do.